**A bodiless POST that archives a Managed Agents session**

No JSON payload appears in the shell command below. The URL picks the Managed Agents session on Amazon Bedrock, and the remaining options supply the method, the version and beta headers, and AWS Signature Version 4 authentication:

```bash
curl https://bedrock.$AWS_REGION.amazonaws.com/anthropic/v1/sessions/$SESSION_ID/archive \
    -X POST \
    -H 'anthropic-version: 2026-10-21' \
    -H 'anthropic-beta: managed-agents-2026-04-01' \
    --aws-sigv4 "aws:amz:$AWS_REGION:bedrock" \
    --user "$AWS_ACCESS_KEY_ID:$AWS_SECRET_ACCESS_KEY" \
    -H "x-amz-security-token: $AWS_SESSION_TOKEN"
```

Five environment variables feed it: the AWS region, the session ID, the access key ID, the secret access key and the session token. The operation it invokes is the Claude API's beta Archive Session endpoint.